# Questions and answers on evidence in a competitive brief

These answers reflect the guidance of the `competitive-brief` skill, which ships in the product-management plugin of Anthropic's knowledge-work-plugins repository.

**Can feature ratings rest on a competitor's marketing?**
Marketing claims alone are not enough. The skill says to rate from real product experience, customer feedback and reviews as well. It treats features as a spectrum, so recording "Has feature X" is less useful than asking "How well does it do X?"

**Does the product with more features come out ahead?**
Total feature count is not the measure. The comparison should be weighted by what matters to target customers, and each capability area should carry a "why it matters" explanation, since buyers do not value all features equally.

**Where is a competitor's positioning found?**
The skill points to the homepage headline and subheadline, app store or review site descriptions, analyst briefing materials, sales pitch decks (which are sometimes leaked or shared by prospects) and, if the company is public, earnings call language.

**Which evidence best explains why deals are won or lost?**
Win/loss analysis, which the skill regards as the most actionable competitive intelligence, draws on four sources. Interviews with customers soon after they decide are the most valuable and carry the least bias. The sales team's CRM notes can be had right away, but they are biased. Exit interviews or surveys of churned customers and surveys of prospects from lost deals complete the list.

**What undermines a feature comparison?**
Age is one risk, because these comparisons get stale fast and need regular updating. One-sidedness is another: the skill asks for honesty about where competitors lead, on the grounds that a comparison always showing your product winning lacks credibility.